One app integration in the Claude Console takes an Apple Developer Team ID and between one and 32 bundle IDs. It registers those apps for App Attest, the authentication behind `.appAttest` in Claude for Foundation Models, a beta Swift package for using Claude on Apple platforms. Revocation operates on the integration as a whole. Revoking it is permanent and covers every bundle ID that it lists, so apps registered together lose access to Claude together.